**Skeptical here. If Claude ends up calling the same tools either way, how could extra thinking between calls matter?**

Identical calls can still end in opposite answers. Take a made-up inventory case where the user asks whether product MUG-7 will sell out before a reorder lands. Both approaches call `get_record` for MUG-7 (stock 140, weekly sales 20, 35, 61), then `get_record` for supplier SUP-2 (lead time 2 weeks).

The approach that thinks only once, at the start, answers that stock should last the 2 weeks. The one using Claude's interleaved thinking, which is reasoning after tool results, notices that sales are climbing and that an average would be too low. After seeing the lead time, it reasons that 2 weeks of that growth need more than 140 units, and it predicts a likely sell-out in the second week.